**Hidden credentials in Claude Desktop's Code tab**

The **Code** tab in Claude Desktop does not always apply the credential hiding of Claude Code's Bash sandbox. In some sessions there, sandboxed shell commands can read locations that are otherwise hidden by default, such as `~/.aws`, even when `sandbox.credentials.preset` is set to `"standard"`. Which Desktop sessions hide these locations can change. For that reason, configure each location you need hidden or readable, even if your sandboxed commands already work.